**`client.beta.sessions.retrieve(...).usage` in the Python SDK**

`client.beta.sessions.retrieve` returns a Claude Managed Agents session (beta), and the `usage` attribute on the result is the session's total. It exposes `input_tokens`, `output_tokens` and `list_cost`. Consultations with an advisor, the stronger model that the working model can call mid-turn, are included in these numbers. With `client` as an `anthropic.Anthropic()` instance and `session` as the session object:

```python
BETAS = ["managed-agents-2026-04-01"]
total = client.beta.sessions.retrieve(session.id, betas=BETAS).usage
print(total.input_tokens, total.output_tokens, total.list_cost.amount)
```